**What exactly does `read:org_audit` unlock?**

*The name doesn't tell me which endpoints it opens. Is it just for an audit log?*

It reaches well past one log. On a Claude Enterprise Admin API key, `read:org_audit` is a single scope that grants read calls across five APIs:

- Admin API user management: every read endpoint
- Compliance API: every read endpoint
- Plugins API: every `GET` endpoint
- Connectors API: every `GET` endpoint (in beta)
- IP allowlist: the read endpoint (in beta)

A script holding this one scope could, for example, list members, look through plugins and connectors, and fetch the IP allowlist. The scope is read-only, it is meant for security audits, and only the primary owner can create a key that holds it.